Workspaces on Claude Models on Google Cloud (Anthropic managed) all share the same inference geo configuration: every geo is allowed and the default is `"global"`. The Claude Console displays these two settings as read-only, and workspace geo, which governs data at rest, is not configurable either. Because no workspace default or restriction can point to the US, US-only inference requires `inference_geo: "us"` on each request.